Getting answers about deals, commissions, onboarding and partner performance without opening a dashboard is the purpose that one Claude marketplace entry states for its plugin. The entry promises actions as well as answers on those four topics, and it calls both of them instant. The plugin behind the claim is EULER, which is for managing a partner program and accessing a Partner Data Lake with Claude.